# Worked example: creating a Plugin and rolling it back with the Claude Platform Organization API

Suppose an administrator publishes an organization-owned Plugin and later wants members to receive an earlier version. The Claude Platform Organization API handles each stage.

**Creation.** A single call creates both the Plugin and its first version, by uploading that version's files.

```
POST /v1/organizations/plugins
```

**Lookup.** From then on, the Plugin can be retrieved by its ID.

```
GET /v1/organizations/plugins/{plugin_id}
```

**Checking use.** To see how the Plugin is being used, the administrator calls Get Plugin Usage, which reports installs and invocations per plugin for a given day and is paginated. It belongs to the same analytics family as `GET /v1/organizations/analytics/artifacts`, which reports a day's artifact-creation activity by MIME type.

```
GET /v1/organizations/analytics/plugins
```

**Rollback.** After more versions have been stored, the administrator prefers an older one. Update Plugin changes which stored version is served to members.

```
POST /v1/organizations/plugins/{plugin_id}
```

**What follows the rollback.** The update pins the served version, which means that new uploads stop deciding what members get. If the administrator later uploads a corrected version through the API, it is stored, but members continue to be served the pinned version. Pinning cannot currently be undone, either through the API or in claude.ai, so the administrator should accept that lasting effect before sending the update.